**Q: We're taking Claude Managed Agents to production. Should agent and environment definitions live in our Python app, or somewhere else?**

The recommended setup is to define agents and environments as version-controlled files and sync them with the CLI command `ant apply`. That splits the work in two. The CLI owns the control plane, meaning the creating and updating of agents and environments. Your application code owns the data plane, meaning the sessions it starts with the stored agent ID through `client.beta.sessions.create`.

Creating these objects in code, with `client.beta.agents.create` and `client.beta.environments.create` in the Anthropic Python SDK, is for when you must provision programmatically. Even in that case, production code should put the create call in setup and keep it out of the request path.